The operator service account is the identity that your back end uses for every Claude API request it makes for a customer under Linked billing, a Claude Platform OAuth feature in beta. The customer is identified separately, by putting their user profile ID (such as `uprof_01HV9Z`) in the `anthropic-user-profile-id` header. That header makes the request count in the profile's usage, and it does so whether the customer pays or you do. With an SDK you don't set the header by hand, because the SDK sends it from its user profile parameter, which is `user_profile_id` in Python.